For months, a music teacher has been sketching a practice-reminder tool for her students. The plan keeps growing, it now calls for software she doesn't own, and nobody has tried any of it. She wants to know how small a start could be and who should get it first.

The Claude marketplace plugin What If the Lookout Built This, by Lex from SigmaStudioz, covers both points in its review. The listing names "the cheapest working version from what is already at hand" and "the first version shipped to one real person nearby." For the teacher, the first phrase points at what she could build with the tools she already has, and the second at handing it to one actual student close by. According to the listing, the review comes when she asks to have the Lookout take a look.